**Hardening a loop before tenants use it**

Testing a property manager's maintenance bot turned up two worries. The code treats every exit from its loop as a finished answer, and nothing stops one tenant's question from triggering lookup after lookup.

The bot is a hand-written Python tool loop on the Claude API, calling `claude-opus-5-6` with adaptive thinking and breaking when `response.stop_reason != "tool_use"`. Before production, such a loop should handle the other stop reasons, such as `max_tokens`, and limit the number of requests in a turn. The cap of 10 below is the developer's own choice, and `send()` wraps `client.messages.create`:

```python
for _ in range(10):
    response = send()
    messages.append({"role": "assistant", "content": response.content})
    if response.stop_reason == "max_tokens":
        print("Stopped at max_tokens")
        break
    if response.stop_reason != "tool_use":
        break
    # append the tool_result message here
```

Decide also what the tenant sees when the cap is reached.